**Getting the full list of files a Claude Code restore left alone**

The skipped-files warning from a `/rewind` code restore may show only some of the paths it left untouched, and it ends with `run with --debug for the paths`. The complete set can be read from the session's debug log at `~/.claude/debug/<session-id>.txt`. Order matters here: enable logging first and repeat the restore afterward. The Claude Code command that enables it is `/debug`.